**Do the session and thread stream paths mirror each other?**

*I'm writing a URL builder for Claude Managed Agents that appends `/events/stream` to any resource, session or thread. Reasonable?*

That shortcut breaks for threads, because `/events/stream` exists only at the session level. The two paths are:

- Session-level stream: `GET /v1/sessions/{session_id}/events/stream`
- Session thread stream: `GET /v1/sessions/{session_id}/threads/{thread_id}/stream`

No `/threads/{thread_id}/events/stream` endpoint exists, even though the Python SDK method is named `client.beta.sessions.threads.events.stream`. A 404 on a stream URL means the path or an ID is wrong, or the request has no managed-agents beta header at all. Managed Agents is in beta (`managed-agents-2026-04-01`), and the thread endpoints are beta-gated, so without the header they don't exist.